Zoom Meeting SDK signatures tend to go wrong in a few typical ways, according to the Zoom plugin for Claude in Anthropic's knowledge-work-plugins repository. The meeting number may be in the wrong format because it contains non-digit characters, so formatting should be stripped. The payload's `exp` field may be too long or too short, or the client and server clocks may be skewed. Developers also mix the Meeting SDK signature with REST API OAuth or JWT app-type tokens, which are different things.